Ngozi's Claude Code plugin refactors JavaScript modules, and she wants proof that the project's tests still passed afterwards. So far she opens each transcript and scrolls to find the test output.

`claude plugin eval` (Claude Code v2.1.269 or later) has no custom-code graders that could run the tests for her, but the check can happen inside the run in three parts:

1. The case's prompt asks Claude to run the tests and write the outcome to a file, for example: "After refactoring, run `npm test` and write the outcome to `test-result.txt`."
2. One grader, a pass/fail check, grades that file.
3. A `tool_used` grader whose `input_match` names the command, here `npm test`, asserts that the command ran.

The file shows the outcome, and the `tool_used` grader shows that the command was executed. A build check follows the same pattern.